**Q: I assume the routing in the oncall-kit example just follows CODEOWNERS, since that's the official record?**

It doesn't. The routing tree in the fictional examples/run1-webshop/ONCALL.md of anthropics/oncall-kit maps each failure class to an owner, and where records conflicted, the Interview phase settled them in favor of who actually responds. For card-declines, CODEOWNERS named @payments-core, but incident threads showed @risk-eng responding, so @risk-eng became the owner on 2026-06-02. In the rest of the tree, webhook-lag and checkout-latency go to @payments-core, with CDN-config causes of latency routed to @web-platform, and anything company-blocking escalates immediately to @eng-escalation.